Lena maintains a small helper agent inside a plugin. Each teammate's repository holds different instruction files, and she wants her helper to run without picking up any of them. The answer since Claude Code 2.1.271 is `omitClaudeMd`. She can set it in the agent's frontmatter or in the JSON passed through `--agents`. It lets custom subagents and plugin subagents run without three kinds of CLAUDE.md file: the user's, the project's and the local one.

One category stays in place. Managed policy files still load even when `omitClaudeMd` is used, so Lena cannot use the option to make her subagent skip them. It removes only the user, project and local files.